**Q: The system prompt for my agent mentions `$HOME` literally. Do I need to backslash every dollar sign when I define it inline for `ant`?**

No. Put quotes around the heredoc delimiter and the shell performs no expansion inside the body, so Anthropic's `ant` CLI receives the text as written. With `<<'YAML'`, the whole definition for the beta `beta:agents create` command fits before the closing `YAML`: name, model, a multi-line `system: |` prompt and a `tools:` list.

```sh
ant beta:agents create <<'YAML'
name: Research Agent
model: claude-opus-5-6
system: |
  You are a research assistant. Cite sources for every claim.
  Write $HOME literally in shell examples.
tools:
  - type: agent_toolset_20260401
    default_config: {permission_policy: {type: auto}}
    configs:
      - {name: web_fetch, enabled: true}
      - {name: web_search, enabled: true}
YAML
```

Both web tools are true because this research agent needs the web; otherwise set both to false.